# The Claude Code Base Action and Its Trust Model

The Claude Code Base Action, published as `anthropics/claude-code-base-action` and documented in `base-action/README.md` of the anthropics/claude-code-action repository, is a GitHub Action that runs Claude Code inside GitHub Actions workflows. Its purpose is to serve as a foundation: any custom workflow can be built on top of Claude Code with it.

Anthropic describes the action as "a thin wrapper that installs and runs Claude Code with the inputs you provide." It does not enforce any trust boundaries on its own. The caller, meaning whoever writes the workflow that invokes the action, is responsible for ensuring that both the working directory and the prompt are trusted.

The working directory matters because of how Claude Code is configured. Running the base action in a directory is equivalent to running Claude Code in that directory. Claude reads project-level configuration from there, including `.claude/`, `CLAUDE.md`, `.mcp.json` and similar files. The action's own setup steps also run from the working directory, so its contents are in play during setup as well as during the task itself.

Some workflows process input that cannot be trusted: issues, pull requests from forks and external comments. For these, the README directs users to a different action, `anthropics/claude-code-action`, and gives three reasons:

1. It provides actor permission checks.
2. In pull request contexts, it restores project configuration from the base ref.
3. It is the supported path for those scenarios.

The division of labor between the two actions follows from this. The base action runs Claude Code with what it is given, where it is placed, and leaves the judgment about trust to the workflow author. `anthropics/claude-code-action` adds the checks that untrusted input calls for.